**Q: I added a thinking budget to my tool-using Claude Opus 4.5 integration. Now forcing a tool call errors out, and I don't see any reasoning between tool calls. What am I missing?**

Both symptoms come from rules of extended thinking, the deprecated Claude API mode that pairs `thinking.type: "enabled"` with `budget_tokens`. First, forced tool calls aren't compatible with it: a request that forces a tool call returns an error, so stop forcing the call while the budget is set. Second, thinking between tool calls requires a beta. In this mode Claude Opus 4.5 does its thinking at the start of the assistant turn, and you need that beta to get further reasoning between one tool call and the next.